**Q: A colleague told me that in the EU, an earlier mark that's simply our name in another language can count against us. Is that how Anthropic's trademark clearance skill sees it?**

Yes. The `/ip-legal:clearance` skill in the claude-for-legal repository states that the EU's foreign-equivalents doctrine treats a translation of a mark as the same mark for confusion purposes. That is why it has Claude check translation equivalents, the proposed mark rendered in the relevant languages, when non-English-speaking jurisdictions are in scope.

The skill makes a related claim about sound: phonetic equivalence across scripts is a recognized basis for conflict. It gives this as the reason to check transliterations into scripts such as Cyrillic, Arabic or Thai. Any match is a flag for attorney review, because the skill is a first pass and not a clearance opinion.